**`environments/cloud.yaml` and `skills/pr-summary/` in an `ant apply` repo**

`environments/cloud.yaml` and `skills/pr-summary/` illustrate two resource formats of `ant apply`, the Managed Agents sync command in Anthropic's `ant` CLI (2.18.0 or later). The YAML file contains the environment create body:

```yaml
name: summarizer-env
config: {type: cloud, networking: {type: limited, allow_package_managers: true}}
```

`skills/pr-summary/` is not a single file. It counts as a skill because it is a directory that has `SKILL.md` at its root, at `skills/pr-summary/SKILL.md`.